Before asking her engineering team to host anything, product manager Sofia wants to see for herself what linking Claude to an online service feels like. She has no server of her own to practice on.

An example remote MCP (Model Context Protocol) server exists for following along with the setup:

```text
https://example-server.modelcontextprotocol.io/mcp
```

Sofia can add it as a Custom Connector, Claude's bridge to internet-hosted MCP servers. She opens Settings in Claude Desktop or Claude in her browser, clicks "Connectors" in the sidebar, clicks "Add" at the top-right and picks "Add custom connector". She pastes the URL into the dialog and clicks "Add". After a successful connection, hovering over "Add to Example Remote Server" in the message area's "Connectors" menu displays the server's resources and prompts.